`managed-agents-2026-04-01` belongs to the family of Claude Platform beta headers, which give access to experimental features and new model capabilities before these become part of the standard API. It is the one required for Claude Managed Agents outcomes, where an agent iterates until a rubric is met. The value also appears when listing a session's output files with the Python SDK, since filtering by `scope_id` needs it:

```python
files = client.beta.files.list(scope_id=session.id, betas=["managed-agents-2026-04-01"])
```